`/claude-api build-eval` does not bring a framework along with it. When this command from the `claude-api` skill is used to build an eval (inputs, a runner and grading) for a Claude-powered app, the approach is to read how the codebase is already structured and then fit the eval into that structure. A repository with its own conventions for scripts or tests gets an eval that follows those conventions.